**K–2 Lesson Types A and B in `k12-lesson-plan-creation`**

Lesson Type A and Lesson Type B are the two kinds of K–2 English language arts lesson defined by `k12-lesson-plan-creation`, a skill included with Claude for Teachers. Type A is Phonics/Decoding and goes with RF (Foundational Skills) standards. Type B is Comprehension via Read-Aloud and goes with RL/RI (Reading Literature / Informational) standards. Claude is told to determine the type from the target standard. The two share a brief phonics review warm-up and differ in their primary focus.